For a Model Context Protocol (MCP) client that lets users set up a local MCP server in one click, certain security controls are obligatory and have to be in place ahead of execution. No install or configure command for the local server may run until they are satisfied. These are MUST-level requirements addressed to clients offering the one-click flow, and they come from SEP-1024, the proposal created on 2025-07-22 whose accepted design is preserved without later protocol changes.